Avoiding contractual commitments, filtering competitor mentions and removing personally identifiable information (PII) are three guardrails for a Claude customer support chatbot. The first ensures that the agent does not make promises or enter agreements without authorization. A competitor mention filter maintains brand focus by keeping rival products and services out of replies. PII removal strips such data from responses, except where it is explicitly required and authorized.